While fixing a data pipeline, Claude edited a config file in a neighboring repository that Darnell, an analytics engineer, had not meant to touch. Since then he opens every session by typing a reminder to change only this project's files.

Claude Code can enforce that boundary itself with `permissions.blockWritesOutsideWorkingDirectories`. The setting makes the `Write`, `Edit`, and `NotebookEdit` tools refuse paths outside the working directories. It applies in every permission mode, so switching modes during a session does not lift it. There is one exception: some of Claude Code's own files are left out of the block.

The key can go in any settings file, meaning user (`~/.claude/settings.json`), project (`.claude/settings.json`), local (`.claude/settings.local.json`), or managed settings from an organization. Darnell wants the rule beyond this one repository, so he adds it to his user file.